The instrument-data-to-allotrope skill, which is part of Anthropic's Bio-Research plugin and converts instrument data to Allotrope format, has an auto-detection pattern for NanoDrop files. When it attempts to identify the instrument from a file's contents, it looks for four column headers: "Sample Name", "Nucleic Acid Conc.", "A260" and "A280". The pattern also includes the 260/280 and 260/230 ratio columns.